**Worked Example: A Freelancer's Paperwork with Basic Docs**

Suppose a freelance illustrator named Dana has a new US client and has added Basic Docs, a plugin from the Claude marketplace. The client wants a W-9, and Dana also needs to send an invoice.

*The IRS form.* The plugin's basicdocs-freelancer-us component covers IRS forms for a freelancer or contractor paid by US clients. The W-9 is one of four forms it names. The others are the W-8BEN, the SS-4 for an employer identification number and the 1040-ES for estimated tax. For each one, the component explains what the form asks and fills it.

Dana asks Claude for help with the W-9. Following the sequence in the plugin's listing, Claude finds the form, explains every box in the agency's own words, and enters what Dana says. Dana then receives a link at which to check the PDF, sign it and download it. The listing states that none of this is legal advice and that the plugin hands nothing in, so delivering the signed form is left to Dana.

*The invoice.* Government forms are not the plugin's only use. A person can also ask what a visa asks for, or make an invoice or a résumé. Invoices come from the basicdocs-documents component, which builds a document from what the person says in the chat. Dana describes the job, and the result is a PDF made on basicdocs.app for Dana to check and download.

The same component makes five other kinds of document: a receipt, an estimate, a timesheet, a résumé and a cover letter. If the client later asks for an estimate on a second job, Dana can request it the same way.